**Q: Am I right that the single agent loop kit flags holes in my eval after the baseline and suggests a task for each?**

Yes. In the check-in that ends Step 1: Baseline of the single agent loop kit (anthropics/single-agent-loop-kit), every chain or break that the eval does not cover is listed, each with the task that would be added for it. A chain is a set of agents that run together in production. A break is a way a change can go wrong, such as a lost rule, a wrong pick of skill or tool, or an unwanted write. The list has an order: gaps that the next change touches come first. These tasks are proposals at that point, and they are added only once the person agrees.